Gareth maintains a service that runs several restricted commands at once on Linux. He is a tidy programmer, so he puts the clean-up step where it runs after every attempt, including attempts that fail before the command starts.

With Anthropic Sandbox Runtime (srt) used as a library, that habit does harm. Wrapping is the step that turns a command into its sandboxed form, and `cleanupAfterCommand()` is the call that removes the host mount points afterwards. A wrap that threw, for instance with a `LinuxSandboxProfileError`, has already released everything it held. Calling `cleanupAfterCommand()` for it anyway causes a sandbox that is still running to lose its mount points.

Gareth should therefore restructure the code so that `cleanupAfterCommand()` is called only for wraps that succeeded, and skip it on the path that handles a wrap that threw.